**Why would a modest-looking schema be expensive to compile?**

*Curious about the mechanics. I've always judged schemas by line count, and I hear that's misleading for Claude structured outputs.*

Line count can mislead because the limits concern the compiled result. Optional parameters, union types, nested objects, and the number of tools interact, and the combination can make the compiled schema disproportionately large. A few nested objects full of optional, union-typed fields, repeated across many tools, mixes all four features. Such a request may clear the explicit check of 256 tools with `strict: true` and still hit trouble: internal size limits return a 400 error, and as a final limit the API enforces a compilation timeout of 180 seconds, which very large compiled results might reach. Some limits differ on Claude 5.5 and earlier models.